**When retention questions go to the cloud provider**

Sometimes the answer to "how is my Claude data retained?" comes from a cloud provider's own data retention and compliance documentation instead of from Anthropic. That happens when the provider is the data processor, and its documentation then describes the equivalent controls. Two platforms work this way: Claude Models on Google Cloud (Google managed) and Amazon Bedrock. They should not be confused with Claude Models on Google Cloud (Anthropic managed) and Claude Platform on AWS, where Anthropic is the processor.